`create` on `client.beta().sessions()` starts a Claude Managed Agents (beta) session from a `SessionCreateParams` value in the Anthropic Rust SDK. The parameters below name an existing agent and environment by ID, enable async tools and set a budget. The amount is in cents, so "2500" caps the session at $25.00. The budget has to be in this request, because it can't be added afterward.

```rust
let cap = BetaMonetaryAmount::builder().amount("2500").currency(BetaCurrency::Usd).build();
let params = SessionCreateParams::builder()
    .agent(&agent_id)
    .environment_id(&environment_id)
    .build()
    .async_tools(BetaManagedAgentsSessionAsyncToolsParams::enabled())
    .budget(BetaManagedAgentsBudget::limit(cap));
let session = client.beta().sessions().create(params).await?;
```